Many production bugs appear only when system load, third-party behavior and real user data combine in ways that a staging environment can't replicate. Artificial test conditions also make race conditions and performance problems behave completely differently. According to Anthropic, these are the drawbacks of reproducing an issue locally, a method whose benefit is visibility into code execution through breakpoints and step-through debugging. The company sets out this trade-off in its October 2025 article "Fix software bugs faster with Claude."